**Q: I already handle the Zoom `rtms_stopped` webhooks. I'm thinking I should watch the signaling WebSocket for closing too, and put any reconnect code there. Does that sound right?**

Yes, that matches the RTMS lifecycle guide in the partner-built Zoom plugin from the anthropics/knowledge-work-plugins repository. Alongside its handling of the `rtms_stopped` webhooks, the guide registers a listener for the signaling WebSocket's `close` event. The callback receives a code and a reason, which the example logs. The guide marks this handler as the place to implement reconnection if you need it, and the example leaves that logic as a comment.

```javascript
signalingWs.on('close', (code, reason) => {
  console.log('Signaling closed:', code, reason);
  // Implement reconnection if needed
});
```